**Keeping cached messages valid across turns**

To keep hitting the cache through a multi-turn Claude API conversation that uses extended thinking, leave the thinking budget alone. Code that recalculates the budget on each turn, perhaps raising it for harder questions, alters the cached prompt, because the budget's value belongs to that prompt. Cached messages then miss and hits go to zero. The setting that must stay constant from first turn to last is `budget_tokens`.